**Go SDK. Where's Enterprise Frontier Safeguards on a retrieved user profile?**

Look at `Efs` inside `Programs`. Retrieving a Claude Platform user profile returns a `programs` field that shows which Anthropic programs apply to that profile, with one key per program. Examples are `cyber` and `efs`, the latter standing for Enterprise Frontier Safeguards. The Go and C# SDKs capitalize these names: the field is `Programs`, and the keys are `Cyber` and `Efs`. Every user profile has every key, so the presence of `Efs` tells you nothing about whether the program applies. Read the value instead. It's either `null`, meaning Anthropic has no status to report for that program, or an object whose `status` is `active`, `pending` or `rejected`.